**GetFileGeneralAccess and ModifyFileGeneralAccess**

`GetFileGeneralAccess` and `ModifyFileGeneralAccess` are the two operations under the General Access tag of the Zoom Docs API. Each works on a file's general access setting at `/docs/files/{fileId}/general_access_setting`, where `fileId` identifies the file. `GetFileGeneralAccess` retrieves the setting with GET, and `ModifyFileGeneralAccess` modifies it with PATCH. The Zoom plugin's Zoom Docs reference in Anthropic's knowledge-work-plugins repository lists them as follows:

```
GET   /docs/files/{fileId}/general_access_setting   GetFileGeneralAccess
PATCH /docs/files/{fileId}/general_access_setting   ModifyFileGeneralAccess
```